**What saving can an agent with dozens of tools expect?**

A typical range of 20 to 40 percent fewer tokens shows up in production Claude API traffic for requests whose `tools` array lists 10 to 49 tool definitions. A larger test case, a project-management agent benchmark with 75 tools, saw billed input tokens fall by roughly 38 percent at equal task accuracy; Anthropic measured that internally on a production Claude model. Neither number is a guarantee, because the shape of the workload changes the outcome. Both come from turning on programmatic tool calling, where Claude's scripts invoke tools through code execution (`code_execution_20260120` or newer).